Migrating from Claude Sonnet 5 to Claude Sonnet 5.6 leaves three specifications unchanged: the base price of $2 input and $10 output per million tokens, the 1M-token context, and the 128K max output. Three others shift. The default of the `effort` parameter on the Claude API goes from `high` to `medium`. Adaptive thinking, where the model decides how much to think, becomes always on. The reliable knowledge cutoff advances from January 2026 to October 2026.